Some organizations trust AI coding agents to lead development and others keep them in an assisting role. That divide is presented as a sign of significant upside for anyone investing early in expertise and best practices. The benefits claimed for strategic adopters are faster delivery timelines, better use of engineering resources, and developers freed to focus on architecture and problem-solving. Both claims are Anthropic's, made in the 2026 State of AI Agents Report.